A product designer prototypes in the Code tab of the Claude Desktop app. She hits her session limit just before a meeting and wants the half-finished change to proceed while she is away.

The session-limit card in the Code tab has a checkbox labeled **Auto-continue when limits reset**. With it checked, the Desktop app retries the interrupted turn after the reset, and the card shows the retry time so she knows when work will resume.

A week later she decides she wants nothing to restart without her. Turning automatic continue off takes two steps: she unchecks **Auto-continue when limits reset** on the card, and she also turns automatic continue off in the Claude Code CLI, the command-line program that the Desktop app wraps.